**Q: We connected Jira and Confluence to Claude Tag with an API token. That's set-and-forget, right? I thought those tokens lasted until someone revoked them.**

They don't last indefinitely. Atlassian API tokens expire, and their maximum lifetime is one year, so the token behind your Claude Tag Jira & Confluence connector will lapse.

Plan the replacement ahead of time. Before the old token expires, sign in as the dedicated Atlassian account that Claude uses, create a new API token at `id.atlassian.com/manage-profile/security/api-tokens`, and rotate the connector's credential to the new token. As with the first token, Atlassian displays the new one only once, so store it somewhere retrievable when you create it.